# Checklist: launching Claude Code with bypassPermissions in a container

In `bypassPermissions` mode, Claude Code drops most permission prompts and safety checks. Tool calls run right away, even writes to protected paths, the small set of paths holding repository state and Claude's own configuration.

- [ ] **The environment is isolated.** Use a container, VM, or dev container without internet access, where Claude Code can't harm your host system.
- [ ] **The user isn't root.** On Linux and macOS, starting or allowing the mode as root or under `sudo` yields `--dangerously-skip-permissions cannot be used with root/sudo privileges for security reasons`. Restart as a non-root user. The dev container configuration runs Claude Code as non-root and suits autonomous runs in a container.
- [ ] **The mode is enabled at launch.** A session started without it can't enter it later. Set `permissions.defaultMode: "bypassPermissions"` or pass one of these equivalent flags:

  ```bash
  claude --permission-mode bypassPermissions
  claude --dangerously-skip-permissions
  ```

- [ ] **You've answered the warning.** The first interactive start shows a dialog asking you to accept responsibility for actions taken without permission checks. Accepting writes `skipDangerousModePermissionPrompt` as `true` to `~/.claude/settings.json`, and later sessions skip the dialog. Declining exits Claude Code. Non-interactive mode shows no dialog.
- [ ] **The job tolerates the remaining stops.** The actions that no mode auto-approves still end in a prompt or a denial by default, and the Remove-Item in PowerShell denies still apply. You can turn off the prompt for dangerous `rm` commands, and the sandbox's auto-allow mode can approve some removals in inline scripts.